# Design note: layering tool approvals in Claude Desktop managed configuration

Claude Desktop gives administrators several separate controls over whether a tool is present and whether Claude asks before using it. This note records how the December 2026 releases shaped each layer.

**Removing a built-in tool.** `disabledBuiltinTools` lists tools to turn off. Release v19.9903.0 (2026-12-10) allowed a `WebSearch` or `WebFetch` entry to be an object with `tool` and `surfaces`, so the entry can cover Code alone or everything except Code. It also introduced the entry `mcp__memory`, which turned off Claude's memory outside Code.

**Policy per MCP tool.** Servers in `managedMcpServers` carry a `toolPolicy`. From v18.57950.1 (2026-12-08), in Chat and Cowork, an `allow` on a tool's exact name outranked a wildcard `ask` such as `"*"`. A policy can therefore ask broadly and name its exceptions. The built-in Microsoft 365 connector has a condition: an `allow` naming a tool that sends mail, changes events or posts in Teams counts if device management or the Admin Console is its origin.

**Persistent approvals for writes.** Release v19.9903.0 added the boolean `mcpWriteToolsAlwaysAllowEnabled`, which allows persistent approvals for write tools:

```json
{
  "mcp": {
    "writeToolsAlwaysAllowEnabled": false
  }
}
```

It shipped beside two keys unrelated to approvals: the boolean `iosSimulatorEnabled` (`codeSurface.iosSimulatorEnabled`, allowing the iOS Simulator) and the integer `coworkVmDiskSizeGB` (`workspace.vmDiskSizeGB`, the workspace VM disk size).

**Browser steps.** Under `builtinBrowserEnabled`, v18.35363.2 (2026-12-04) ended step-by-step questions on private sites that a person added to Allowed sites, for Cowork tasks that the person attends. The key that preserves those questions is `mcpPersistentAlwaysAllowEnabled`, set to `false`. Its reach is wider than the browser, because saved approvals in Chat and Cowork end as well.